Teams that make removing single points of failure a priority have reason to look at what stays centralized in each multi-agent design. Anthropic's "Multi-agent coordination patterns: Five approaches and when to use them" points out that event-driven coordination through a message bus depends on one central piece, the router, to determine each event's destination. The decentralized alternative has agents working through a persistent store with no intermediary, and the post says it meets that priority more completely. That alternative is the shared state pattern.